`Bearer` precedes the Developer API key in the `Authorization` header of a direct HTTP request to the Claude API. A Messages request written this way begins:

```http
POST /v1/messages
Authorization: Bearer YOUR_API_KEY
anthropic-version: 2026-10-21
content-type: application/json
```

Anthropic's own tools take the key differently. Both the Claude SDK and the CLI read it from an environment variable, `ANTHROPIC_API_KEY`, so with them you set the variable rather than write the header yourself.